A freelance developer named Ines has decided that her client's recipe-site assistant, built on the Claude API, should treat different questions differently. She opens her editor to write the code that sorts requests and realizes she has nothing to sort them into yet.

What she is building is a routing workflow, where Claude categorizes each request and the application sends it to a specialized pipeline. The first step is defining the categories of content or requests that the application needs to handle. Ines lists hers on paper: ingredient substitutions, technique explanations and meal planning.

Each category then gets its own specialized prompt template, so she writes three. With the list and templates in place, she can add the categorization call, which asks Claude to choose one of her predefined categories, and use its answer to select the template.